**Q: Expansion project already running. Does the Employment Legal plugin for Claude only handle the kickoff?**

No, it also covers projects that are in progress. The Employment Legal plugin includes a skill named expansion-update, which updates the status of an international expansion project that has already begun. An update does three things: it recalculates what is now unblocked, it flags anything overdue, and it surfaces the next priorities. The skill is separate from expansion-kickoff, which starts the planning for a new country. Use expansion-kickoff to begin and expansion-update to bring the status current after work has happened.